**Q: I run Claude Code headless. Can a hook hold a tool call and decide later, instead of answering on the spot?**

Yes. Claude Code 2.1.89 (April 1, 2026) added a `"defer"` permission decision to `PreToolUse` hooks, the hooks that run before a tool call. With `"defer"`, a headless session could pause at that tool call.

To continue, resume the session with `-p --resume`. The hook then re-evaluates the call, so deferring postpones the decision and does not approve anything by itself. The hook gets a fresh chance to decide when the session comes back. This decision value was introduced in 2.1.89, which is the minimum version your automation needs.